**Bringing a file into Zoom as a whiteboard**

Importing a whiteboard into Zoom involves separate calls for separate jobs. Uploading the file for import is `POST /whiteboards/files`. Creating the new whiteboard by import is `POST /whiteboards/import`, and checking how that import stands is `GET /whiteboards/import/{taskId}/status`. An imported whiteboard file can be downloaded with `GET /whiteboards/{whiteboardId}/files/{fileId}`. The Zoom plugin for Claude lists these four Zoom Whiteboard API operations in its reference under the File and Import tags.